Housekeeping managers at a hotel group want three buttons beside their Claude rota assistant: hand it another document, see what it has been given, and take a document back. The developer was about to track all of this in a separate database table.

Claude Managed Agents calls these attachments resources, and the Anthropic Java SDK manages them on an existing session (one run of an agent) through `client.beta().sessions().resources()`. Its `add` attaches a resource, `list` enumerates the attached ones, and `delete` detaches one. The params classes for adding and deleting come from `com.anthropic.models.beta.sessions.resources`.

```java
import com.anthropic.models.beta.sessions.resources.ResourceAddParams;
import com.anthropic.models.beta.sessions.resources.ResourceDeleteParams;

var resource = client.beta().sessions().resources().add(session.id(), ResourceAddParams.builder()
    .betaManagedAgentsFileResourceParams(BetaManagedAgentsFileResourceParams.builder()
        .fileId(file.id())
        .build())
    .build());

var listed = client.beta().sessions().resources().list(session.id());

client.beta().sessions().resources().delete(resource.id(), ResourceDeleteParams.builder()
    .sessionId(session.id())
    .build());
```

Each button maps to one call, and `file` is a document uploaded beforehand with `client.beta().files().upload(...)`.